**Q: What's the highest output cap I can put on a Claude Sonnet 5.6 batch request? Writing this in C#.**

Set `MaxTokens` to 128,000 or less. The field is `max_tokens` in the request body, `MaxTokens` in C# and Go, and `maxTokens` in Java and PHP.

No beta header lifts that ceiling. Extended batch output isn't available for Claude Sonnet 5.6, so sending `output-300k-2026-03-24` leaves the model's output limit where it is. Review this if your batch code comes from Claude Sonnet 5.5, Claude Sonnet 5, Claude Sonnet 4.6 or Claude Haiku 5.5.

When a job needs more than 128,000 output tokens, divide it into several requests that each stay within the limit. A request above the limit gets an `errored` result.